While building a tutoring app on Electron, Mei has a list of in-meeting features to wire up: sound, camera, the attendee list, recording a lesson, sharing a screen and sending messages. She wonders which part of the Zoom Meeting SDK Electron wrapper to look in.

All six belong to the feature controllers. The Zoom plugin, a partner-built plugin for Claude in Anthropic's knowledge-work-plugins repository, explains in its Meeting SDK Electron architecture guide that this layer covers audio, video, participants, recording, share and chat. The guide ends that list with "etc.", so these six are examples and the list is not complete.

Feature controllers are one of the wrapper's core layers, listed separately from the meeting service facade and the settings service/controllers. For each feature, Mei gets the controller, registers event callbacks, invokes the async action, and handles the callback result or error codes.